A game developer, Sota, lets Claude Code try three throwaway physics experiments in the background. He wants none of them, yet each delete is refused with `worktree has commits that are not pushed anywhere`. His workaround is pushing junk branches just to clear the list.

Before Claude Code v2.1.260, that was one of only two options, the other being to remove the worktree (the session's separate git checkout) by hand; deleting again got the same refusal. Version 2.1.260 changed this for background sessions, which Sota manages in agent view, the research-preview screen that `claude agents` opens. A refusal over unpushed commits then named the worktree's branch and the number of unpushed commits, and deleting the session a second time discarded the worktree together with its commits. Sota should read the branch and count first and push anything worth keeping, because the second delete throws those commits away.